**Q: A teammate says every Claude API agent should ship with compaction, context editing and subagents from day one. Ours makes two small tool calls and answers. Is he right?**

Not for that agent. The agent-loop hygiene techniques target one situation: deep loops in which bulky results keep accumulating. They are context editing (clearing old tool uses or thinking), compaction (a server-side summarize-and-continue edit), client-side pruning (collapsing old tool results yourself) and subagents (nested loops that absorb heavy steps).

A loop of two small calls never triggers any of them, so the added machinery is pure overhead. Profile your traffic first, and add these techniques only when the profile shows long loops with large results piling up in the conversation.